Luis, an operations analyst at an insurance software company, compiles a monthly report of tokens consumed by a long-running Claude assistant. He copies the headline totals from each response, and a colleague asks whether those totals cover the steps in which old conversation gets summarized.

They do not. In the Claude beta Messages API, compaction is the server-side request that summarizes a context being closed, and its token usage appears as a `compaction` entry in `usage.iterations`, the per-iteration breakdown. The tokens of a `compaction` entry are not included in the top-level `usage` fields, such as `input_tokens` and `output_tokens`. A report built only from the top-level numbers therefore leaves them out. To show them, Luis has to collect the `compaction` entries separately:

```python
compactions = [
    e for e in usage["iterations"] or [] if e["type"] == "compaction"
]
```